Customer-managed encryption keys (CMEK) on the Claude Platform leave rotation and revocation of the key with the customer. Both actions take place in the customer's own key management service (KMS), which is either AWS KMS or Google Cloud KMS. That KMS can also log key operations. For the details of what revoking a key covers, Anthropic points readers to the CMEK docs.